A colleague set up Claude Haiku 5.5 in Azure for a hotel's review-reply drafter and named it `review-replies`. The developer wiring up the Python code is about to type the model's ID into the request.

Claude in Microsoft Foundry expects the deployment name in `model`, and that is not necessarily the model ID. A deployment is the model instance called through the API. Its name defaults to the ID (`claude-haiku-5-5` here), but this one was customized:

```python
import os
from anthropic import AnthropicFoundry

client = AnthropicFoundry(
    api_key=os.environ.get("ANTHROPIC_FOUNDRY_API_KEY"),
    resource="example-resource",
)

message = client.messages.create(
    model="review-replies",
    max_tokens=1024,
    messages=[{"role": "user", "content": "Thank a guest who praised the breakfast."}],
)
```

Custom-named deployments are created in the Foundry portal to manage different configurations, versions, or rate limits. A deployment's name cannot be changed after creation.